Database restore is the recovery path for a stalled rollback in self-hosted Claude Managed Agents. It applies when an upgrade has migrated the database and the old release refuses to work with the migrated version. The procedure puts a backup where the deployment's database was and then starts the release that the backup was taken from. The cost is data loss: whatever clients wrote from the moment the backup started onward is discarded.